A request body that names only the Sealed Safety Data bucket may be missing a setting. When you attach your own Amazon S3 bucket, or create a workspace with it attached, through the Claude Admin API for Enterprise Frontier Safeguards (beta), two failures are solved by extending `inference_data_privacy` in that very request. Leaving Anthropic Human Review on is corrected with this entry, shown in Python:

```python
"human_review": {"type": "disabled"},
```

That fixes `human_review_on_with_external_storage`. Adding `transcripts_storage`, the field for Transcripts and Safety Cases, set to type `external` with the same ID as `safeguards_storage`, fixes `transcripts_storage_required`.